An integration engineer polls his organization's Claude activity list every few minutes and finds it crowded with entries that nobody on the team seems to have caused. Their number rises whenever he polls faster.

His own script is producing them. Each request to the Compliance API automatically generates a logging activity of type `compliance_api_accessed`, and that includes calls to `GET /v1/compliance/activities`. He can leave them out of the results with the exclusion filter, which cannot be combined with `activity_types[]` in one request:

```
GET /v1/compliance/activities?exclude_activity_types[]=compliance_api_accessed
```

A similarly named type means something different and stays in these results: `compliance_review_case_responded` is recorded when a customer's response closes a review case through the Compliance API.